**Q: Some of my Etsy buyers leave reviews in other languages. I assume Review Replies for Etsy just answers everything in my language?**

No, it follows the buyer's language. The `reply-to-reviews` skill in the Review Replies for Etsy plugin drafts public replies to Etsy reviews "in the seller's voice and the buyer's language," as its Claude marketplace listing puts it. The voice of the draft is yours, while the language matches the person who wrote the review. This skill is intended for a seller who wants to answer reviews, respond to them or thank buyers for them. It also covers the case where a seller pastes in a review and asks Claude for a reply to it.